**Q: We ship an MCP client with one-click server setup. What does complying with SEP-1024 involve, and will it break anything?**

Your team has to update the client's local server installation flow to meet the new security requirements, chiefly consent before any install command runs. SEP-1024, a Model Context Protocol (MCP) proposal created on 2025-07-22, says clients can make these changes in new versions without breaking existing functionality. The visible difference is in the user experience: people will encounter consent dialogs in places where there were none before. SEP-1024 is a Final, historical record of the accepted design, so confirm the details against the current MCP specification and its changelog.